**Memory portability in the Claude apps**

Memory can travel in two directions between Claude and other AI providers. An import brings memories from another provider into Claude. An export takes Claude's memory out, either as a backup or for migration to a different service.

Imports are offered on six plans: Free, Pro, Max, Ultra, Team, and Enterprise. The supported platforms are the web and Claude Desktop. One group is excluded: Enterprise organizations that use the legacy memory experience can't currently import memory.

That exception exists alongside two versions of memory from chats. The new, improved experience is available on all plans (Free, Pro, Max, Ultra, Team, and Enterprise), while a small number of users on those plans remain on the legacy experience. A person's plan therefore doesn't reveal which version they have, and the import steps differ between the two.

Settings gives the answer, and there are two Settings layouts to account for. A user is on the new memory experience if either of these is visible:

- Settings > Memory
- A "Generate memory from chats" setting in Settings > Your Claude, in the updated Settings layout

A user is on the legacy memory experience if either of these is visible instead:

- Memory in Settings > Capabilities
- A "Generate memory from chat history" setting, in the updated Settings layout

The two setting names in the updated layout are easy to confuse. The one ending in "chats" signals the new experience, and the one ending in "chat history" signals legacy.